**Model check: who qualifies as a reader**

The model check in Claude API preserved thinking admits two kinds of reader for a replayed `thinking` block. The first is the model that produced the block. The second is any member of a fixed set of other models. Anthropic's Preserved thinking page lists which models read which blocks under "Which model switches keep the reasoning on the Claude API". As of 2026-09-03, a block replayed to a model outside both groups is dropped and the request proceeds.